Failed verification of a webhook from Zoom Scribe, Zoom's file transcription product, should prompt three confirmations. The shared secret has to match the job notification config, the signed string has to include the timestamp header, and the raw body has to be captured before any JSON parsing. The partner-built Zoom plugin in anthropics/knowledge-work-plugins gives this list in its Scribe troubleshooting guide, which describes the current sample pattern as HMAC-SHA256 with a `sha256=` prefix using `x-zm-request-timestamp` and `x-zm-signature`.